**My Claude Code `MEMORY.md` is under 200 lines, so it can't be getting cut off, can it?**

It can, because line count stopped being the only limit in Claude Code 2.1.83. `MEMORY.md` is the index file for Claude Code's memory, and that release made the index truncate at 25KB as well as at 200 lines. A file with long lines can pass 25KB while staying below 200 lines, so being under the line limit doesn't rule out truncation. Check both numbers: keep the index within 200 lines and within 25KB if you want to avoid having it truncated.